**Am I right that the vidIQ plugin for Claude looks at more than search demand when it suggests what video to make next?**

Yes. Search demand is one of five inputs used by vidiq-next-video-planner, the vidIQ plugin's component for choosing a next video. The other four are channel fit, competitors, outliers, and trend timing. With those inputs it ranks original next-video opportunities for an authorized YouTube channel, so the result is an ordered set of options. The plugin's listing in the Claude marketplace says to use it for topic selection and for evidence-based briefs. It is described as working on a channel that has been authorized.